**How to inventory runtime configuration in the Configuration Interaction Audit**

Step 1 of the Configuration Interaction Audit, stage 3 of the Claude Security plugin's attack-surface-analysis skill, directs Claude to build a configuration inventory as follows.

1. **Record the pin.** The starting instructions give a pin, and every claim in the audit is relative to it.
2. **Check the stage-2 handoff, if one exists.** Compare its pin with your own before using anything else in it. Its authentication boundary locations and recorded enforcement points seed the later enforcement-point inventory, but each must be verified against the code. They are leads and never replace the inventory.
3. **Fix the scope.** Cover options read at runtime from a configuration file or CLI flags. An environment variable or runtime command that writes the same internal variable is recorded as a precedence source for that variable.
4. **Enumerate from parser ground truth.** Use option registries, config-file parsers and CLI flag tables. Documentation supplies claims about intent, never the inventory.
5. **Normalize to internal state variables.** Aliases, negated forms and deprecated names often map several user-facing options onto one internal flag. Interactions happen between internal variables, and reports map back to user-facing names.
6. **Describe each option.** Note its user-facing names, internal variable, type, default value, validation applied and read sites.
7. **Write down the resolution order.** This covers precedence across sources, last-write-wins rules, includes, conditional configuration blocks and reload semantics. Every path by which a later or higher-precedence source silently overrides a security-relevant setting is an interaction site.
8. **Log doc-vs-code mismatches immediately.** These are undocumented options, options accepted but never read, and wrong documented defaults.